**Handover memo: the market-research agent**

You are inheriting our coordinator agent on Claude Managed Agents (beta), defined with the Python SDK, so here is why it looks the way it does.

We built it in the usual order for multiagent setups. The first version had a roster, the list of agents it may delegate to, containing nothing but `{"type": "self"}`. Only afterward did we add a second agent on a cheaper model for the reading-heavy jobs. Follow the same sequence if you start another agent.

Please leave `self` in place. The worker was created as its own agent and listed next to that entry, so the roster now reads:

```python
"predefined_agents": [worker.id, {"type": "self"}]
```

Here `worker` is the object returned by the worker's `client.beta.agents.create` call. Adding it did not end self-delegation. Our prompt reserves copies for a sub-analysis that needs the coordinator's full capability.

Because the agent can be spawned as a copy, its `description` states both the overall job and what one copy should own. We patterned ours on this example: "Researches a question end to end. A copy can be spawned to own one well-scoped sub-question."

Dynamic workflows have been on since the `self`-only version. An agent in that state needs a `system` prompt line saying when to start a workflow run, such as reading sources in parallel and merging the findings when dozens must be read. One exception matters if you reuse the design for an agent that answers one question at a time and delegates only its reading to copies of itself. That agent sets `workflows: {"type": "disabled"}` and omits the run sentence, unless a question spans hundreds of documents.